To tell an external store which transcript it is reading or writing, the Claude Agent SDK supplies three pieces of information: the working directory, encoded in a stable and filesystem-safe form; the UUID of the session; and, only for subagent transcripts or sidecar files, an extra suffix that separates them from the main conversation. These travel together in a `SessionKey`. The Python SDK names the fields as shown below, while TypeScript uses `projectKey`, `sessionId`, and `subpath`.

```python
class SessionKey(TypedDict):
    project_key: str
    session_id: str
    subpath: NotRequired[str]
```